Before recommending an upgrade, a security-minded developer asks what Claude Code has done about two worries: an extra command slipped inside a block of inline shell text, and a sandboxed session altering the folder where skills are defined.

Claude Code 2.1.38 made a change for each. It improved heredoc delimiter parsing to prevent command smuggling. A heredoc is a shell construct that feeds in a block of text up to a marker word, the delimiter.

The release also blocked writes to the `.claude/skills` directory in sandbox mode. The condition matters: the block is stated for sandbox mode. These were the two items listed for 2.1.38, so the developer names that version as the one that introduced both protections.